# Worked example: reading EFS bucket status with the Admin API in Python

An administrator wants to see the state of the buckets that their organization has registered for customer-owned storage under Enterprise Frontier Safeguards (EFS, in beta). In the Admin API, each bucket is represented by an External Storage, which is Anthropic's record of the bucket and not the bucket itself.

For one known ID, the Python SDK call is:

```python
import anthropic

client = anthropic.Anthropic()

storage = client.beta.organization.external_storage.retrieve(
    "estrg_01SDCCSbTxrXDpWc1phhtcfK"
)

print(f"status: {storage.status.type}")
```

The printed value is one of four, and each has a matching label under **Storage destinations** in the Claude Console.

| `status.type` | Console label | What it means |
| --- | --- | --- |
| `pending_configuration` | Needs setup | The bucket is registered but not yet activated. |
| `available` | Ready | The bucket is activated, and no workspace uses it. |
| `active` | Active | One or more workspaces are set to use it. |
| `draining` | Draining | A workspace used it before, and none does now. |

Suppose the output is `status: draining`. The administrator keeps the bucket, along with Anthropic's access to it. Had the output been `available` or `active`, the field `status.healthy` would report whether the latest check passed, and a value of `false` appears in the Console as **Failed last check**. A value of `true` is weaker evidence, since it can persist after the bucket stops working.

To see every bucket, the administrator calls `GET /v1/organizations/external_storage`. The newest records come first, with 20 on a page by default and up to 1,000 when `?limit=` is passed. The response's `next_page` value, sent as `?page=`, fetches the following page.